Claude Desktop can apply the broad `"all"` checks on MCP servers even though an administrator configured `"off"`. This can happen when any managed source sets `managedSourcesBehavior` to `"merge"`, or when the value was placed in an unsuitable location. The suitable locations are server-managed settings, an MDM or OS-level policy, or a managed settings file on a device with neither such a policy nor a Claude Code value in the HKCU registry. The key in question is `desktopMcpServersListScope` (Claude Desktop v6.28899.2 or later).